Comparing the workspaces shown in the Claude Console with those returned by the Admin API can reveal one missing entry. At `platform.claude.com/settings/workspaces`, the **ID** column covers every listed workspace, and the default one is among them. The Admin API's List Workspaces endpoint omits the default workspace from a plain call. To get it into the response, pass `include_default=true`.